Losing a stream that was already delivering events never ends the TypeScript reference custom tool loop for Claude Managed Agents (beta), because a timeout there may surface as a runtime's own error:

```typescript
} catch (error) {
  console.log(`Stream failed, reconnecting: ${error}`);
}
```

Failures while opening the stream, retrieving the session or listing history are thrown, except for an `Anthropic.APIError` whose status is 408, 409, 429, 5xx or absent. However an attempt ends, cleanup runs `stream?.controller.abort()`, and a new attempt waits for `await sleep(1000)`.